The launch of a ferry-timetable chatbot is two weeks away, and its lead developer keeps a spreadsheet titled "things that might stop working." The bot is written in Python and is moving from a 0.x release of the Anthropic Python SDK to 1.x. So far the spreadsheet holds guesses collected from teammates.

Anthropic publishes the real list. The migration guide in the SDK's GitHub repository is the authoritative record of what breaks between 0.x and 1.x:

`https://github.com/anthropics/anthropic-sdk-python/blob/main/MIGRATION.md`

Every breaking change appears there with its before code and its after code. She can take each entry, search the chatbot's codebase for the "before" pattern, and rewrite any match to the "after" form. The spreadsheet then gets one row per entry in the guide, and the guessed rows can be deleted.